To see which tracked values an edit to a telemetry destination altered, read the `updates` array of its `platform_telemetry_destination_updated` activity in the Compliance API feed (`GET /v1/compliance/activities`). Four kinds of change are recorded there, always in the same order. A new endpoint URL comes first as `endpoint_url`, followed by a new traces URL as `traces_endpoint_url`, a new content mode as `traces_content_mode`, and a switch among the workspaces types "all", "include" and "exclude" as `workspaces`. An update that touches none of them leaves `updates` empty.